**Five platforms for Zoom SDK downloads**

Five platforms can be chosen when fetching a Zoom SDK package: iOS, Android, Windows, macOS and Linux. A developer picks one of them and then downloads the package. The choice is made after opening the app's **Download** section in the Zoom App Marketplace, according to the Marketplace reference of the partner-built Zoom plugin for Claude in Anthropic's `knowledge-work-plugins` GitHub repository.